Visitors to a science museum can ask a chat widget to reserve planetarium seats. The reservations succeed, yet the widget displays a raw dump of the model's last reply where a friendly sentence should be.

On the Claude Messages API, a response's `content` is an array of typed blocks. The agentic loop, which keeps running tools while `stop_reason` equals `"tool_use"`, exits when that value changes. At that point the natural-language answer lives in a text block of the last response. In Python, scan for that block by type and read its `text` attribute:

```python
final_text = next(block for block in response.content if block.type == "text")
print(final_text.text)
```

These lines belong after the `while` loop, where `response` refers to the most recent result of `client.messages.create`. The widget shows `final_text.text` to the visitor.